# Submodules and the Stop hook in Claude Code self-hosted environments

A self-hosted environment (public beta on Team and Enterprise plans) runs Claude Code cloud sessions on your own infrastructure through a runner process. Its reference Stop hook, `stop-hook-nudge.sh`, prompts Claude at most once per turn to commit and push when the project directory has uncommitted changes or unpushed commits. These lines from the script show how it calls git:

```sh
d="$CLAUDE_PROJECT_DIR"
GIT_OPTIONAL_LOCKS=0
export GIT_OPTIONAL_LOCKS
git() { command git -c core.fsmonitor= -c core.hooksPath=/dev/null "$@"; }
s=$(git -C "$d" status --porcelain --ignore-submodules=dirty -- . ':(exclude).claude/' 2>/dev/null)
```

For a submodule, the hook looks at the commit it is on and ignores the files inside it. Three cases follow.

| State of the submodule | What the hook does | Consequence |
| :- | :- | :- |
| On a new commit | Prompts Claude until the parent repository records the commit | `ignore = all` in `.gitmodules` does not silence the prompt |
| Has uncommitted files | Gives no prompt | The work exists only on the runner's disk |
| Has unpushed commits | Does not check | The parent can reference a commit that nobody else can fetch |

The `git()` wrapper exists because hooks run outside Claude Code's Bash sandbox. A checkout's git settings can name a program for git to start, and the script's calls skip some of the features that do this. They leave others in place. The sandbox alone is therefore not enough protection, and operators should isolate sessions by hardening the deployment.